The Explanatory Output Style plugin, from the Claude marketplace, works as a session hook. It includes one component, a hook named SessionStart, which runs when a session starts. Because of that hook, installing the plugin is all the user has to do: from then on, it activates automatically at the beginning of each new session and Claude begins including educational insights about the code.